A logistics company's developer wrote an automation that manages workspaces and keys for the engineers building a route-planning tool on the Claude API. Dispatchers now use claude.ai, and his manager asks him to point the same automation at their organization. He assumes every step carries over.

The Admin API does serve both kinds of Claude organization, but it manages different things in each. In the engineers' Claude Console organization, which is for building with the Claude API, it manages members, workspaces, and Developer API keys. In the dispatchers' Claude Enterprise organization, which is for Claude apps such as claude.ai, it manages members and groups. Members appear in both lists. Workspaces and Developer API keys belong to the Console side, and groups, which connect members to custom roles, are the Enterprise addition. He writes the dispatcher automation around members and groups, using an Enterprise Admin API key.